Code that reads metadata for a Claude-generated file (one the assistant created via tool use) can count on only two values being non-null: the `id` string and the `filename` string, which is the display name. Five other fields may come back null, namely `claude_chat_id`, `created_at`, `md5`, `mime_type` and `size_bytes`. Together these seven fields form the Claude Compliance API's `GeneratedFileRetrieveResponse` object, which this request returns:

```
GET /v1/compliance/apps/chats/generated-files/{claude_gen_file_id}
```